**A homegrown skill that goes uncounted**

An employee uses a skill that their company wrote, in a chat already switched to the November 20, 2026 session rule. Skill and plugin use was assigned to the `sessions` object whether or not a session started that day. For some skills not made by Anthropic, though, the Claude Enterprise Analytics API received no name. Such a skill could be missing from List User Activity, lowering the sum over `chat` and `sessions` of `distinct_skills_used_count`.